**Handling an Enterprise Admin API key for the Claude Tag API**

The Enterprise Admin API key gives access to the Claude Tag API, a beta API with which Claude Enterprise organizations read and change how Claude behaves in Slack channels and workspaces. Two handling rules apply to this key: don't share it, and don't check it into source control. The reason is its lifetime. It is an organization-owned credential that stays usable after the person who created it is gone. Code can read it from the `ANTHROPIC_API_KEY` environment variable instead of holding it in a committed file.